**Is it really worth auditing my eval harness before running it? I'd rather just launch the full set and see what breaks.**

Launching first is the expensive way to find bugs. An eval for a Claude-powered app has a runner, which sends each input through the app, and a grader, which scores each output. Auditing both before the first paid run takes minutes, and it catches most wiring bugs before they cost a full pass of Claude API calls. The minimum audit has four checks: push known-pass and known-fail outputs through the whole pipeline, feed obviously bad answers to any model-based judge, force an API error to see how it gets recorded, and compare the pilot run's noise floor with the change you hope to detect.